# Code review: summarizing attestation updates in Python

The function below formats one parsed `org_security_control_attestation_updated` activity from the Claude Compliance API feed (`GET /v1/compliance/activities`). The activity records updates to an organization's attestation for the security control named in `control`.

```python
def summarize(a):
    if a["action"] == "renewed":
        return f'{a["control"]}: renewed'
    return f'{a["control"]}: {a["previous_status"]} -> {a["status"]}, until {a["review_date"]}'
```

**Renewals are undercounted.** Saving again with the same status may be recorded as `renewed` or as `changed`. A `changed` activity whose `status` and `previous_status` match is such a save.

**Three lookups can fail.** `previous_status` is absent when `action` is "attested". `status` is absent when the attestation was cleared. `review_date`, the UTC day (ISO 8601 date) on which the attestation was due to stop taking effect, is absent when there was no end date or the attestation was cleared.

**Raw statuses are hard to read.** Each one is an administrator's claim: `completed` that the organization meets the control, `control_failed` that it does not, and `accepted_risk` that it accepts the risk of not meeting it. `unspecified` is also a possible value.

```python
LABELS = {
    "completed": "meets the control",
    "control_failed": "does not meet the control",
    "accepted_risk": "accepts the risk of not meeting the control",
}

def summarize(a):
    before, after = a.get("previous_status"), a.get("status")
    if a["action"] == "renewed" or (a["action"] == "changed" and before == after):
        text = "saved again with the same status"
    else:
        text = f'{a["action"]}: {LABELS.get(before, before)} -> {LABELS.get(after, after)}'
    if a.get("review_date"):
        text += f', due to end {a["review_date"]}'
    return f'{a["control"]}: {text}'
```